**Of the things I set through system messages inside `messages`, which outlive a Claude compaction?**

Only tool changes can carry over. When mid-conversation system messages (`role: "system"` entries in `messages`) fall within the summarized turns, the Claude API summarizes them with everything else, so their text instructions and per-message effort levels stop applying. To carry tool changes forward:

1. Put the `inline-tools-2026-09-15` beta header on the compaction request, so the returned block records them in `tool_changes`.
2. Return the block unmodified.
3. Include the same header on every request that contains the block.

Instructions and effort levels have to be stated again in a new system message. Compaction with preserved thinking is itself in beta (`compact-2026-09-04`) on models such as `claude-sonnet-5-5`.